**I'm reviewing a pull request that builds Claude Message Batches items. The author put `block_binding` directly under `params`, as a sibling of `thinking`. It looks off to me. What's the right nesting?**

Your instinct is right: `block_binding` belongs one level deeper, inside the item's `params.thinking`. It holds `prefix_mismatch_behavior`, which decides how the API handles a thinking block whose preceding content changed after Claude produced it. The correct fragment is:

```json
"params": {
  "thinking": {
    "type": "adaptive",
    "block_binding": {
      "prefix_mismatch_behavior": "error"
    }
  }
}
```

Because it lives in `params`, the setting is per item, so each item that needs it must carry it. With `"error"`, an item whose block fails the check resolves as `errored`. An item that leaves it unset has invalid blocks dropped or, on some models, possibly let through.